**Q: I manage an engineering department where about five people use Claude Code and everyone else ignores it. Has Anthropic written anything for someone in my position?**

Yes. Anthropic published a guide titled "Scaling Agentic Coding Across Your Organization," and its intended readers are technical leaders. It frames the central question for those leaders this way: "How do you scale agentic coding tools from a handful of early adopters to an entire engineering organization?" Claude Code is the example of an agentic coding tool that it names. To address that question, the guide shares best practices for rolling out such tools across an organization, which matches your move from a small group of enthusiasts to the whole department. It is listed on claude.com as a 37-minute read.